How value moves through an industry is mapped differently for three structures. Where the industry is fragmented, the analysis looks at consolidation dynamics and how margins differ by scale. Where it is a platform or network, the focus is on the ecosystem's participants and what value passes among them. Where it is vertically structured, the work lays out value chain layers with a typical margin for each. Anthropic's competitive-analysis skill, in the anthropics/financial-services repository, assigns this to Step 2, industry economics.